**Briefing: the Discord plugin for Claude Code**

Discord is one of the plugins listed in the Claude plugin marketplace, on the page claude.com/marketplace/plugins/discord. Its listing describes it as a "Discord channel for Claude Code" and calls it a messaging bridge, meaning that it connects Discord messaging with Claude Code.

Access control is part of the plugin itself. The marketplace description puts it in a single phrase: "Discord messaging bridge with built-in access control." The bridge and the controls over access to it therefore come together in the same plugin.

Those controls are managed through one command:

```
/discord:access
```

According to the listing, this command covers three areas:

- pairing
- allowlists
- policy

An allowlist is, in general usage, a list of entries that are permitted. The listing names allowlists alongside pairing and policy as the things a user manages with `/discord:access`.

The marketplace page also carries a "View source" link to the plugin's source and an install counter. When the page was recorded, that counter read 32,323 installs, a figure that belongs to that moment and can change as more people install the plugin.